When a user focuses a text box in an app built on the Claude API, no question has been submitted yet, but that event is already a suitable signal to begin filling the prompt cache with the large context they will ask about. The earliest available moment is the recommended one, since cache creation time is hidden by running alongside the user's input. This advice comes from the Claude Cookbook's recipe for speculative prompt caching, which warms the cache with a `max_tokens=1` request.